**Q: I have an export with work order numbers and hours booked. Is that enough to load as operation actuals in data-consolidate?**

Not without more columns. For the Claude for Manufacturing data-consolidate skill, an operation actuals file must carry a production work order, an operation sequence, a work center, hours booked, and a quantity completed. Hours may be split into setup and run or given as one lumped figure. Such files usually also carry part number, closed date and unit of measure.

A file with a work order and hours but no operation sequence is a work order cost file, not operation actuals. The skill's instruction is to name it as a work order cost file and not load it into `operation_actuals`.